**Checking whether a new MCP tunnel came with its token**

Creating an MCP tunnel sometimes issues the tunnel's token in the same step, returning it once in the create response; for other tunnels the token is revealed separately. The Claude Compliance API feed (`GET /v1/compliance/activities`) reflects the difference. In the first case, the creation entry has the token's id in `tunnel_token_id` next to the `tunnel_id`. In the second case, `tunnel_token_id` is missing. The entry's type is `tunnel_created`.